**The `Authorization` header for count_tokens on Google Cloud (Anthropic managed)**

The `Authorization` header authenticates a request to Claude's beta count_tokens endpoint on Google Cloud (Anthropic managed). Its value is the word `Bearer` followed by an access token. In a curl command, that token comes from running `gcloud auth application-default print-access-token` inside `$( )`, so the shell substitutes the command's output into the header before the request is sent.

```bash
curl https://claude.googleapis.com/v1/projects/$ANTHROPIC_GOOGLE_CLOUD_PROJECT/locations/global/workspaces/$ANTHROPIC_GOOGLE_CLOUD_WORKSPACE_ID/invoke/v1/messages/count_tokens \
    -H 'Content-Type: application/json' \
    -H 'anthropic-version: 2026-10-21' \
    -H "Authorization: Bearer $(gcloud auth application-default print-access-token)" \
    -d '{"messages": [{"content": "Hello, world", "role": "user"}], "model": "claude-opus-5-5"}'
```